**Before and after: what a model override changes in a Managed Agents session**

Consider an agent in Claude Managed Agents (beta, header `managed-agents-2026-04-01`) whose `model` object sets both an `effort` level and an `inference_geo` pin. Two CreateSession bodies refer to it in different ways.

Before, with a versioned reference:

```json
{
  "agent": { "type": "agent", "id": "agent_abc123", "version": 4 },
  "environment_id": "env_abc123"
}
```

This session takes `model`, `system`, `tools`, `mcp_servers` and `skills` from the agent. A bare string such as `"agent_abc123"` behaves the same way in this respect. With either form, those five settings are not fields of the session request.

After, with an override:

```json
{
  "agent": {
    "type": "agent_with_overrides",
    "id": "agent_abc123",
    "model": { "id": "claude-opus-5-6" }
  },
  "environment_id": "env_abc123"
}
```

The `agent_with_overrides` form replaces any of those same five settings for this one session, and `version` may be left off, as it is here. The diff appears to change only the model, but three things have moved:

1. The session runs on `claude-opus-5-6`.
2. The agent's `effort` is gone. It is not carried into a `model` override, and because this override names none, the session runs at the default effort level of `claude-opus-5-6`.
3. The agent's `inference_geo` pin is cleared for this session, because the override omits it.

Both values are honored when they are written inside the override, so the fix is to repeat them there:

```json
"model": {
  "id": "claude-opus-5-6",
  "effort": "<effort level wanted for this session>",
  "inference_geo": "<the value the agent pins>"
}
```